**I was going to send Claude compaction requests without my tool definitions and with a shorter system prompt, since it's just summarizing. Any downside?**

Yes, if you keep turns with thinking blocks on a model with preserved thinking, such as claude-fable-5-2. For that thinking to remain valid, `system` and `tools` have to match in three places: the requests that produced the thinking, the compaction request, and the requests that come afterward. Trimming them for the compaction call breaks the match. It can even fail the compaction request, because that request checks the thinking blocks it carries.

There's one exception: a tool marked `defer_loading: true` that nothing has referenced is exempt from the matching rule. Otherwise, send your usual `system` and `tools` on the compaction request. Claude API compaction is in beta under `compact-2026-09-04`.